When your team needs to see what a prompt and response actually said, Enterprise Frontier Safeguards (in beta) supplies readable copies, written by Anthropic into your own bucket. The set of copies might be wider than you expect, since it can cover requests for which no Safety Case, the record that your team reviews, ever arises. Work out ahead of time which people get read access to that bucket. These readable copies are called Transcripts.